Dutch, French and English are the three languages in which Claude's Omnicasa plugin can prepare real estate ad texts and property descriptions. Whether the job is a new text, a rewrite or a translation, the material comes from the data of the property itself, and saving happens once the text has been approved. The skill responsible is named `listing-texts`.